Kenji tests tooling for a game studio. Plugin authors send him links to zipped builds, and he has been downloading each archive by hand before trying it in Claude Code.

He can skip the manual download with the `--plugin-url <url>` flag of the `claude` command. Claude Code fetches a plugin `.zip` archive from the URL and loads it for that one session, without installing it. There are two ways to load several archives. Kenji can repeat the flag once per link:

```bash
claude --plugin-url https://example.com/a.zip --plugin-url https://example.com/b.zip
```

He can also put the URLs in a single quoted value, separated by spaces:

```bash
claude --plugin-url "https://example.com/a.zip https://example.com/b.zip"
```

For a plugin that is already on disk, the matching flag is `--plugin-dir`.